A woman has inherited a tin of her grandmother's recipe cards, all written by hand. She would like a cooking assistant to work from those cards directly instead of making her retype them.

In the kitchen device made by Gambit Robotics, Claude uses optical character recognition (OCR, reading text from an image) to read recipe text from photos, and that includes handwritten recipes. She could give the device a photo of a card as her recipe. Gambit's co-founder Nicole Maffeo ranks what comes after the reading higher. In Anthropic's case study she said, "OCR matters, but reasoning and extended context matter more." In her words, "Claude's real differentiator is its ability to reason through complex, real-world situations while maintaining long-running context and natural conversation."